Amazon Bedrock and Claude Platform on AWS both sign Claude `count_tokens` (token counting) calls with AWS SigV4, but their addresses and headers differ. Bedrock uses `bedrock-mantle` as host prefix and signing name, with the path `/anthropic/v1/messages/count_tokens`. Claude Platform on AWS uses `aws-external-anthropic` for both, has the path `/v1/messages/count_tokens`, and adds an `anthropic-workspace-id` header. The two URLs are:

```
https://bedrock-mantle.$AWS_REGION.api.aws/anthropic/v1/messages/count_tokens
https://aws-external-anthropic.$AWS_REGION.api.aws/v1/messages/count_tokens
```